**`--defer-shutdown-max-min` for `claude self-hosted-runner`**

`--defer-shutdown-max-min <minutes>` is an option of the `claude self-hosted-runner` command, added in Claude Code 2.1.238 on August 20, 2026.

```
claude self-hosted-runner --defer-shutdown-max-min <minutes>
```

It controls what the runner does when it receives SIGTERM, the termination signal. The runner keeps serving the sessions attached to it, parks whatever is left once the given number of minutes has passed, and then exits.